Changing how the postmortem PDF opens takes no hand-written layout work in the "Ship Your First Managed Agent" workshop. The agent, which runs on `claude-opus-5-5` unless its model is changed, rewrites the layout code it wrote itself, and an edit to the skill's folder publishes a new skill version. A participant checks the change by opening a fresh session and repeating the request for the postmortem. The Claude Code prompt behind this optional Part 4 exercise is `make the postmortem open with a one-page exec summary`.